**An eleventh run is refused although several are idle**

With six workflow runs working and four idle, a Claude Managed Agents session (beta) is already at its default maximum of 10 open runs, since idle ones are counted. A run is the execution of a workflow program that the agent wrote. The session may start any number of them over time, but an eleventh open at once is refused. The agent sees an error on its tool call. The client's signal is a `workflow_run.error` whose `error.type` reads `max_workflow_runs_error`.